Standard token costs are the only charge for sandboxed code in certain Claude API requests. It makes no difference whether the code filters web results automatically (dynamic filtering) or is something Claude runs directly, such as a calculation. The condition applies per request: it must include `web_search_20260209`, `web_fetch_20260209` or a later version of one of them. When the web tool is left out, the usual pricing for the code execution tool applies.